**Why do some rows on my Claude OAuth app's User events tab have no Connection ID?**

The **User events** tab in the Claude Console shows a **Connection ID** only for sign-ins that have one. The ID identifies a sign-in connection, the lasting link to a user's Claude account, and a sign-in without offline access doesn't make one.

Two other details help when reading the tab. It covers sign-ins from the last 28 days, so a user whose latest sign-in is older won't appear. And when the `openid` scope was used, **Identity** shows the `sub` from the user's ID token claims, which tells you whose sign-in a row is. You open the app with the Admin role. Signing in with Claude is in beta.